Kenji, a freelance web developer, has reorganized his laptop. A client's project now lives in a different directory, and he would also like the automated summary of that project to arrive on weekdays only. He assumes he must create a second job and throw away the first.

The existing job can simply be changed. It is a local scheduled task in Claude Code Desktop, and **Edit** on the task's detail page changes its instructions, schedule, folder, or other settings.

Kenji opens the **Code** tab, clicks **Scheduled** in the sidebar (or **Routines**, the earlier name), selects the task, and clicks **Edit**. In the form he points the task at the new folder and picks the **Weekdays** schedule, which runs daily at a chosen local time but skips Saturday and Sunday. He can reword the instructions in the same form.